**Claude's image resize rule by resolution tier**

The resize rule picks the largest size that keeps an image's aspect ratio while meeting two limits of the Claude model at once. The edge limit caps the length of either side, and the visual token limit caps the image's token cost.

| Resolution tier | Edge limit | Visual token limit |
|---|---|---|
| Standard | 1,568 px | 1,568 tokens |
| High-resolution | 2,576 px | 4,784 tokens |

Satisfying only one column is not enough; the final size has to pass both.